**My manager believes Claude's per-customer billing tokens are a finished, stable feature. Right?**

Not right. The per-customer credentials of Linked billing are issued through Claude Platform OAuth, and that is a Beta Service, meaning prerelease software. Anthropic provides it under your agreement with Anthropic, for example the Commercial Terms of Service, together with the Service Specific Terms. While the beta lasts, three things can change: the endpoints, the parameters, and the behavior. It also might not be suitable for production use. Tell your manager that an integration built today, including the code that calls Claude with a customer's OAuth access token and the code that refreshes it, may need updating as the beta proceeds.